**What exactly gets reported back to Claude when `confirm` returns false?**

An error result for that call, after which the run keeps going. `confirm` is the approval callable that you pass to a driver in the beta computer toolset of the Claude Python and TypeScript SDKs, and a refusal from it doesn't terminate the agent. Take a `type` call that a person declines. The text delivered to Claude is:

```text
The user did not grant permission to run 'type'. Do not retry it unless the user asks you to.
```

The message names the refused tool and tells Claude to hold off on retrying until the user requests it. Plan your code around a run that continues past the denial.